Data quality checks are among the online validation steps that Anthropic's data team lists for analytics agents in "How Anthropic enables self-service data analytics with Claude" (June 2026). Basic checks of this kind ensure that a field the agent references is up-to-date, complete and free of anomalies. The team calls them generally good hygiene, reasoning that an agent may use the right field in the appropriate way and still be working from data that is itself incorrect.